**What's the literal JSON for a computer action I never ran because the one before it blew up?**

With Claude's computer use toolset (`computer_toolset_20260801`), send this `tool_result`, using the `id` of the skipped `tool_use` block as `tool_use_id`:

```json
{
  "type": "tool_result",
  "tool_use_id": "toolu_...",
  "toolset_name": "computer",
  "is_error": true,
  "content": "Not executed: an earlier computer action in this turn failed."
}
```

Copy the `content` string exactly, without rewording it or adding details. Send one such result for every action that came after the failure in that turn. The action that actually failed is different: it gets `is_error: true` with your own description of the problem. The browser use tool has a separate halt text, so this string applies only to computer actions.